New installs and upgrades of the self-hosted Claude Managed Agents Docker Compose stack need different handling for the same startup failure. Someone upgrading an existing stack should not add the missing line to `.env`, and should follow the documented upgrade fix instead. Someone installing for the first time appends `CMA_PG_USER=cma_server` to `.env` and reruns `docker compose up --build -d`. The failure in question is `docker compose up` stopping with this message:

```text
required variable CMA_PG_USER is missing a value
```